`_template/PREFLIGHT.md`, the pre-flight checklist for anthropics/claude-code-playground, sets a naming rule for entries. An entry's own name and its folder name must contain no Anthropic trademark, such as "Claude", and no third-party trademark or product name. Fixed parent directories do not count toward the rule; the examples given are `claude-code/` and the model folder under `launch-demos/`.